**Design note: budgeting cache breakpoints and lifetimes in one Claude API request**

Consider a prompt whose tool definitions never change, whose reference context is refreshed daily, and whose conversation grows each turn. Prompt caching is a prefix match, so each point where stability changes is a candidate for a breakpoint, the marker that ends a cached prefix.

Automatic caching, enabled by the top-level `cache_control` field, cannot cover this design alone because it places a single breakpoint. The other boundaries need explicit `cache_control` markers on content blocks. The two mechanisms can share a request, within a budget of 4 slots. Automatic caching occupies one slot, leaving at most three for explicit markers. A request that already carries 4 explicit markers and also sets the top-level field fails with a 400.

Lifetimes follow from the same layout. The automatic breakpoint lives for 5 minutes unless the top-level field includes `ttl: "1h"`. Assigning a TTL (time to live) block by block, such as an hour for the daily context and 5 minutes for a later block, is done with explicit markers:

```json
{"type": "text", "text": "<daily context>", "cache_control": {"type": "ephemeral", "ttl": "1h"}}
```

Longer-lived entries go first, so no 5-minute entry may sit in front of a 1-hour one.

One interaction concerns the final block of the request. An explicit marker there overlaps with the automatic breakpoint. Should their TTLs differ, the API rejects the request with a 400. Should they match, the request is valid and the automatic field has no effect. All of this assumes a model and platform that offer automatic caching.